**Advanced file analysis in Chat (Claude Desktop on 3P)**

Advanced file analysis adds code execution to Chat in Claude Desktop on third-party (3P). When it is on, Claude can run code in a local sandbox against files the user has attached to the conversation. For a conversation inside a project, the code can also run against files in the project's folders. The code stays inside the sandbox and never runs on the host itself.